**`InvalidParams` and `Unsupported` in the MCP Events extension**

`InvalidParams` (`-32602`) is the standard JSON-RPC code, and the MCP Events extension proposal (SEP-3415, created 2026-10-05) uses it for statically invalid requests: arguments that do not match the event's `inputSchema`, a callback `delivery.url` that is malformed or not `https`, or a `delivery.secret` that is not a valid `whsec_` value. `Unsupported` (`-32026`) covers a different case, where the request is well-formed but asks for a capability or option not supported here. Its `data` identifies the option, for example:

```json
{ "feature": "deliveryMode", "value": "push" }
```